**I've written plenty of Messages API streaming code. Can I point my existing accumulator at Claude Managed Agents previews?**

Not unchanged. Event deltas, the live text previews in Claude Managed Agents (beta), deliberately use a different wire format from Messages API streaming. A previewed `agent.message` gets a single `event_start`, followed only by `event_delta` events. Three differences affect your code:

- No start or stop events exist for individual content blocks.
- The previewed event has no stop event of its own.
- The delta type is `content_delta`, not `content_block_delta`.

Logic that waits for a block to open or close won't get those signals. Create an entry when the first delta for an `index` arrives, and replace the preview when the buffered `agent.message` comes in.